Diego, who leads a mobile team, wanted a sign-off rule that applied whenever something was *not* true of a pull request. Habit from years of SQL led him to put NOT in front of the comparison. The check on GitHub replied "a condition has no NOT".

Claude Approvals, the check on GitHub pull requests that reports who still has to approve, refuses a policy file with that message because its conditions have no NOT. A condition is an expression such as `"pr/opened_by = 'ana-acme'"`, in which `=` is the operator. To express a negation, Diego removes NOT and writes the opposite operator in the comparison itself.

He makes the change before expecting any of his other rules to work, since one refusal makes the whole policy file unusable. If the check is titled **This change breaks a policy file**, the fix goes in the same pull request.